A network administrator at a manufacturer gets a ticket: the company wants Claude to pull plugins from its in-house GitLab server, which sits behind a firewall and uses a certificate from the internal certificate authority (CA).

Syncing a plugin marketplace from a self-managed GitLab instance is available in beta for Claude Team and Enterprise organizations. The marketplace distributes those plugins to members. Her checklist has four items:

- The instance's hostname must resolve to a public IP address.
- The instance must accept HTTPS connections from Anthropic's outbound IP addresses.
- It must be able to send outbound HTTPS requests to `api.anthropic.com`, because webhook deliveries for automatic sync go from the instance to that host.
- Since a private CA issued the TLS certificate, she needs the CA certificate in PEM format ready for the GitLab configuration.

These requirements apply to self-managed instances only.